**Rust SDK for Claude: which module has `MessageParam`, and how do I get the reply text out?**

`MessageParam` lives in `anthropic::types::messages`, along with `MessageCreateParams` and `Model`. The reply text comes from `message.text()`. In the beta Rust SDK, the full flow looks like this:

```rust
use anthropic::{
    Client,
    types::messages::{MessageCreateParams, MessageParam, Model},
};

#[tokio::main]
async fn main() -> anthropic::Result<()> {
    let client = Client::from_env()?;
    let params = MessageCreateParams::builder()
        .model(Model::ClaudeOpus5_6)
        .max_tokens(1024)
        .messages([MessageParam::user("Hello, Claude")])
        .build();
    let message = client.messages().create(params).await?;
    println!("{}", message.text());
    Ok(())
}
```

`Client::from_env()?` creates the client. The builder sets the model (Claude Opus 5.6), the token limit and the messages before `.build()` finishes the parameters, and `client.messages().create(params).await?` sends the request to the Claude API.